A plant nursery's agent checks seed availability across many supplier pages. Watching the timestamps, the developer sees that when Claude asks for several browser actions in a turn, each begins only after the previous one ends. She goes through the constructor options looking for a way to overlap them.

No such setting exists. In the browser and computer toolsets, in beta in Anthropic's Python and TypeScript SDKs, calls on one toolset run one at a time, and that behavior can't be turned off. It holds for a browser toolset and equally for a computer toolset.

The tool runner's `run_tools_eagerly=True` option (TypeScript: `runToolsEagerly: true`) addresses something different. It lets a call start before Claude's response ends, while calls on the same toolset still take turns. Her time estimates should assume sequential actions on each toolset.